Marek wrote a shell script to get bug findings onto a pull request with nobody at the keyboard. It finishes without a comment ever appearing. The script calls:

```text
claude -p '/code-review ultra'
```

This command asks for ultrareview, Claude Code's research preview cloud code review, but a `claude -p` run exits before the findings arrive, so it posts nothing. The non-interactive way to post is the `claude ultrareview` subcommand with the `--post` flag, so Marek should change his script to call that.

Running the subcommand with `--post` counts as his consent, and Claude Code posts without asking. The findings appear as one plain comment from his own GitHub account. Posting works on Claude Code v2.1.227 or later when the review targets a pull request on `github.com`, and it requires a claude.ai sign-in. A branch review has no comment to post.